Claude Mythos 5.2 and Claude Fable 5.2 share Claude Fable 5.1's prefix-check behavior, meaning the Claude API's test that nothing before a replayed `thinking` block has changed. For example, rewording a tool's description invalidates thinking minted before the change, while reordering tools is fine. There is one exception. With `prefix_mismatch_behavior` unset, a failed check on the 5.2 models is a 400 on every account, so the record-only mode that merely lists `thinking_mismatch_allowed` does not exist for them.